The GitHub plugin for Claude Code provides security features alongside its tools for repositories, issues and pull requests. Its Claude marketplace listing gives two examples: examining code scanning findings and reviewing Dependabot alerts. Both can be done from Claude Code, which the plugin connects to GitHub through the official GitHub MCP server.